The director of innovation at a law firm keeps getting two questions from practice heads: which tool should their lawyers open for a given job, and in what order should the firm introduce them? She is looking for one reference that handles both.

Anthropic's deployment guide for the legal industry, introduced in a May 15, 2026 article, addresses the first with a product matrix. The matrix shows when to use Chat, Claude Cowork, the Claude Microsoft 365 add-ins, and Claude Platform. For the second question, the guide lays out a three-phase adoption plan, which Anthropic described at publication as one that teams could run right away. Beyond those two parts, the guide covers each Claude product along with the connectors and practice-area plugins purpose-built for legal work.